**Q: Isn't it cleaner to throw a subagent away after every subtask? I assumed keeping its context around only adds expense on Claude Fable 5.**

Keeping it around tends to work in your favor. A subagent is a helper agent to which an orchestrating agent delegates work. With Claude Fable 5, long-lived subagents that retain their context from one subtask to the next save both time and cost through cache reads, where context is read from the cache. They also avoid bottlenecking the run on the slowest subagent. Combine long-lived subagents with asynchronous communication, so that the Claude Fable 5 orchestrator keeps working instead of blocking until each subagent returns.